A margin shown as 68.7%, a multiple shown as 13.5x and a dollar figure shown as 69,632 illustrate one set of default formats for peer-comparison spreadsheets: one decimal for percentages, margins and multiples, and whole dollar amounts with a thousands separator. For a clean, minimal grid, the same defaults omit borders, center every metric and keep column widths and row heights even. They give way to a user's template or stated formatting. Anthropic's comps-analysis skill, found in the anthropics/financial-services repository, is where these suggestions are defined.